To change how severity labels are translated between client, internal and court-facing outputs, a user edits the severity vocabulary map. A new demand letter template, legal hold template, brief style, declaration format or deposition outline structure goes under house style. Notes on judges to know, regular adversaries, friendly and unfriendly venues or standing outside counsel (OC) relationships go under landscape. These three groups sit in the practice profile of the litigation-legal plugin in Anthropic's claude-for-legal GitHub repository, and `/litigation-legal:customize` adjusts them.